A procurement analyst at a logistics company has been asked to shortlist vendors that could keep the firm's AI agents from touching data they shouldn't. She wants to know which products in Anthropic's partner catalog are positioned around that problem. One of them is Cyera. On the Claude Marketplace, Cyera is listed as an AI Security Platform with the label "Powered by Claude." Its tagline states the focus directly: "Trust everything your AI can see and do. Secure your agents from the data layer up." The phrase "from the data layer up" signals where Cyera says its protection begins, which is with the data that agents can reach. For her shortlist, she can record Cyera under AI security, note that it is powered by Claude, and quote the tagline as the vendor's own description.